An online bike shop exposes a public PHP endpoint that receives notifications about its agent runs. Right now it decodes whatever JSON arrives and trusts it, so anyone who learns the address could post a fake message.

These notifications are Claude Managed Agents webhooks, and the Claude PHP SDK verifies them with `$client->beta->webhooks->unwrap`. Pass it the raw request body and the request headers. It checks the signature against `ANTHROPIC_WEBHOOK_SIGNING_KEY` and returns the typed event, or throws `Anthropic\Core\Exceptions\WebhookException`.

```php
use Anthropic\Core\Exceptions\WebhookException;

try {
    $event = $client->beta->webhooks->unwrap(
        file_get_contents('php://input'),
        getallheaders(),
    );
} catch (WebhookException $e) {
    http_response_code(400);
    exit;
}
```

The 400 response is this shop's own choice for rejected requests. Past the `try` block, the handler works with `$event` in place of its hand-decoded JSON.